**Previewing a command that changes directory first**

A command line may move to another folder before doing something destructive, so a preview has to look in the right place. The Blast Radius mod for Claude Code handles this by tracking `cd`, `pushd`, `popd` and `git -C` on that same line. With no such move, the session's working folder is the starting point. If the line uses `cd -` or names a missing folder, no measurement is possible; the command stays held, and the pane tells the user that it couldn't measure.